A podcast transcription company uses its own cloud bucket with Claude but has never set up its own encryption key. The founder wonders whether anyone will hear about it if the bucket breaks.

Two channels exist for customer-owned storage. When a bucket fails or recovers, Anthropic usually emails the organization members whose role lets them manage encryption keys, such as `admin`. Having a key isn't a condition for these emails.

The second channel is the pair of events `external_storage.failed` and `external_storage.recovered`. Receiving them requires organization webhooks, a beta feature of the Claude API, to be turned on. An organization with HIPAA readiness enabled can't use the feature. Otherwise, one that can use customer-managed encryption keys has it, and any other organization, including one with only customer-owned storage, requests access from its Anthropic account team.